A systems integrator setting up a client's plant is asked to have the production report ready each day before the shift starts. He searches the Claude for Manufacturing plugin for a timer setting and finds none.

The plugin, in Anthropic's claude-plugins-official repository, ships no scheduler. Its scheduling document says any mechanism that starts a Claude session on a cadence works, and the plugin does not care which. It names three.

The first is Claude Code's own scheduling, where the customer runs Claude Code and that scheduling is available to them. The second is the operating system, through cron, systemd timers or Task Scheduler, invoking Claude headlessly against a prompt like "run the morning production report for yesterday". The third is a person who simply asks for the report. The integrator picks one and sets it up on the client's side.